When a user wants Claude to watch, review or analyze a video file, for instance a demo, a tutorial, a bug report or a screen recording, the LetMeWatch plugin from the Claude marketplace includes a skill whose description names that situation as the time to use it. The method it relies on is scene detection, which it uses to extract key frames from the file for analysis. This skill carries the plugin's name in lowercase: letmewatch.